**Email or user ID as the join key for Compliance API data?**

*We've always keyed users by email in our SIEM. Any reason not to do the same for Claude activity records?*

Yes: an email address can change, and `user_id` doesn't change with it. Make `user_id` the primary key when joining Claude Compliance API data to events in your security information and event management (SIEM) system.

`user_id` is a stable, opaque identifier for the user account. It is consistent across every Compliance API endpoint and activity payload, and it stays the same after the user's email or display name is updated. On an activity you read it as `actor.user_id`, present when `actor.type` is `user_actor`. Keep `actor.email_address` for matching directory email when a stable ID is unavailable.